**Q: What do I get back from the Bedrock thread events call in Claude Managed Agents, and do I need to figure out the order myself?**

The events arrive already ordered by their `processed_at` timestamp. A call to the beta endpoint `GET /anthropic/v1/sessions/{session_id}/threads/{thread_id}/events` on Amazon Bedrock returns an object whose `data` field is an array. Each element is a `BetaManagedAgentsBedrockSessionEvent`, representing one event of the thread that you named in the path. For example, a `user.message` event might carry `"processed_at": "2026-03-15T10:00:00Z"`, and that value determines where it falls in the array. Alongside `data`, the response can include a `next_page` cursor when further events remain to be fetched.